A travel-planning startup runs its agent in a Claude Managed Agents cloud environment. The agent needs to call a flight-price API from its shell, and that API requires a key. The developer is sketching a small relay process to make the calls on the agent's behalf, and wonders whether the platform already covers this.

For cloud environments it does, and this option is the one to check first. A vault `environment_variable` credential is the first-class way to let an agent call a third-party API or run a CLI that needs a secret. The agent's shell sees only an opaque placeholder. The real secret is substituted at egress, as the request goes out.

The approach has limits. Self-hosted sandboxes do not yet support environment-variable credentials, and a client that validates the key's format locally may reject the placeholder. In those cases the call can move host-side through a custom tool.